**Design note: moving a Claude Agent SDK service from the in-memory store to a key-value backend**

**Current state.** The service is developed against `InMemorySessionStore`, the session store that the Claude Agent SDK provides for development and testing. TypeScript code creates it with `new InMemorySessionStore()` from `@anthropic-ai/claude-agent-sdk`, and Python code with `InMemorySessionStore()` from `claude_agent_sdk`. Autoscaled workers need a shared backend, so we will write our own `SessionStore` adapter, the object that receives transcript entries and returns them for resume.

**Storage layout.** We follow the SDK's key-value reference adapter, which uses Redis (`examples/session-stores/redis` in the TypeScript repository, `redis_session_store.py` in the Python one). It holds a list for each transcript, with `append()` pushing onto the list and `load()` reading it in range. A sorted index of sessions sits alongside the lists.

**Methods.** Names below are the TypeScript ones.

| Method | Needed for |
| :- | :- |
| `append`, `load` | Every adapter; both are required |
| `listSessions` | `listSessions()` against the store |
| `listSessionSummaries` | One-call metadata reads |
| `delete` | `deleteSession()` against the store |
| `listSubkeys` | Resuming subagent transcripts |

The four optional methods are added only where we want that capability to work against the store. This service uses subagents and lists sessions, so `listSubkeys` and `listSessions` are in the first version.

**Data contract.** Each value passed to `append` has the type `SessionStoreEntry`, an object of the form `{ type: string; ... }`. The adapter does not interpret it: entries are opaque and JSON-safe. Three rules bind the implementation. Entries are saved in the order received, `load` hands them back in that order, and every entry returned is deep-equal to the entry that was appended.